**The Files API and Claude Managed Agents on Amazon Bedrock**

The Files API is not part of Claude Managed Agents on Amazon Bedrock (beta). In its place, a new session names the files and folders it will use. These can be located in the sandbox, where the session's tools run. If the session uses Amazon Bedrock AgentCore Runtime, which runs the built-in tools in your AWS account, the files and folders can also be located in Amazon S3 buckets.